**Q: My Zoom Team Chat integration is failing everywhere and I don't know where to start. What should I check first?**

Start with the integration type. That is the first step in the Team Chat preflight runbook of the partner-built Zoom plugin in anthropics/knowledge-work-plugins, which distinguishes two types, each with its own authentication and endpoints:

- The user type, which uses the Team Chat API, authenticates with user OAuth and calls `/v2/chat/users/...` endpoints.
- The bot type, which uses the Chatbot API, authenticates with client credentials and calls `/v2/im/chat/messages`.

Make sure your auth method and endpoints belong to the same type. The runbook's warning on this point is blunt: "If this is wrong, everything else will fail."